Priya manages the data catalogs at a travel company. Her team has reviewed many analyses over the years, and she is frustrated that the understanding gained in each review rarely carries over to the next request. She asks whether a tool could build on what the company has already documented and signed off.

Prophecy makes a claim on this point for Prophecy DataGPT, its plugin for Claude. Among the benefits for data teams and IT, it says they can "Grow a knowledge graph from your catalogs that learns from every approved workflow."

Two inputs appear in that statement. The graph grows from the company's own catalogs, and it learns from workflows that have been approved. For Priya, Prophecy's claim means her catalogs would be the starting point, and each AI-built workflow her team approves would be something the graph learns from.